A catch rate of 72% versus 56% on known bugs separated two Claude Opus models in a code review test, and the higher figure came from the lower effort setting. The 72% belongs to Claude Opus 5.5 at its lowest effort, and the 56% belongs to Claude Opus 5 at high effort. These numbers come from Deloitte, which tests models on code review because its consultants do that work regularly, and they appear in Anthropic's article "How to evaluate new models: four best practices from six teams."